**Handoff memo: what the server engineer needs to know before an Inference hooks setup**

To the engineer building our AI security server, the service that gives Inference hooks an allow or deny verdict before Claude processes a prompt or tool call:

You probably can't enter the settings yourself. Inference hooks exist only for Claude Enterprise organizations, and configuring them takes the `organization:manage` permission in claude.ai. Owners and the Primary owner have that permission, and the Admin role does not include it. Send your URL and headers to an Owner, after checking them against these rules.

**Hosting.** Give us an `https://` URL on port 443. The host has to be publicly routable, and the URL has to answer directly, with no redirect along the way. Please don't send an ngrok address, even for a trial run. Anthropic's network policy blocks ngrok and similar reverse-tunnel services, so deploy to a domain we control.

**Responses.** Both allow and deny go back as HTTP 200 with a valid verdict in the body. Redirects are never followed, and they count as failures. In **Test connection**, any other status appears as "Non-200 status", a body that isn't a valid verdict appears as "Unparseable response", and a verdict that misses the timeout appears as "Timeout".

**Header names.** If you want custom request headers for authenticating the caller, build the names from standard HTTP token characters and write `-` where you might otherwise write `_`. Stay clear of the reserved names:

- request-framing headers such as `Content-*` and `Host`
- proxy and cookie headers
- client-address headers such as `X-Forwarded-*`
- the `webhook-*` signature headers
- anything with the `X-Anthropic-*` prefix

Each header value must be printable ASCII.